Two kinds of recordings arrive at a local newsroom: short reporter voice notes that need text right away, and long council meeting videos. The newsroom's engineer wants staff to handle both through a hosted web page without uploads dying mid-wait.

Zoom Scribe offers fast mode, which processes synchronously, and batch mode, which accepts jobs whose outputs appear later. The partner-built Zoom plugin in anthropics/knowledge-work-plugins, in its Scribe troubleshooting guide "Common Drift and Breaks", advises fast mode for smaller, interactive files. It advises batch mode for large uploads or longer media, where waiting synchronously through the web UI is brittle. Voice notes fit the first, and council videos fit the second.

For hosted UIs, the guide also advises wrapping fast mode in an async request/polling flow instead of holding the browser open for the entire upstream response, since public HTTPS can time out even with a healthy backend.